**Q: Can I turn on `fallbacks` for just the risky turns of a message thread? And is it safe with the tool runner?**

Per-turn toggling isn't the supported pattern. With message threads, server-side fallback (beta, Claude API) is all or nothing: include `fallbacks` on every request in the thread, or leave it off all of them. Two more thread behaviors matter. A turn written by a fallback model isn't stored, and the API might skip a fallback model.

For the tool runner, it depends on streaming. Without streaming, the tool runner works with `fallbacks`. With streaming, the stream can fail after a fallback occurs, so the non-streaming mode is the one to use for this combination.